**An agent for engineers who work in Slack**

Some engineering teams want their agent to operate from the Slack channels that the team uses. When Claude Academy points such teams to further reading in its course on human-agent teams, where people and AI agents share work, it names a specific option for this need. That option is Claude Code in Slack, an agent whose work starts from a team's own channels.